A team that wants Claude Opus 5.6 conversations summarized automatically on Microsoft Foundry needs to look at who hosts the model. Opus 5.6 is supported for this under Microsoft Foundry (hosted on Anthropic) and is absent from the list for Microsoft Foundry (hosted on Azure). The same split applies to Claude Opus 4.7, Opus 4.6, Sonnet 4.6, and versions 5, 5.1 and 5.2 of both Claude Fable and Claude Mythos. The feature in question is threshold compaction, a Messages API beta.